**Q: What are the bracketed labels after each citation in my ip-legal C&D draft?**

Those are source-attribution tags, which show where each citation came from. The cease-desist skill in the ip-legal plugin of Anthropic's claude-for-legal repository tells Claude to preserve them on the citations in a cease-and-desist draft. The skill names six:

- `[Westlaw]`
- `[CourtListener]`
- `[Descrybe]`
- `[user provided]`
- `[model knowledge — verify]`
- `[web search — verify]`

Two of them are flagged `verify`, and citations carrying those tags get checked first. That ordering is a priority, not an exemption for the others: the skill still treats cites as unverified until run through a citator and wants each confirmed as good law before sending.